Auto-renewal mechanics, price escalation, data portability, uptime service level agreements and subprocessor rights are the terms that matter most when a legal team reviews a SaaS subscription deal. Anthropic's anthropics/claude-for-legal repository on GitHub covers them in a reference skill that belongs to the Commercial Counsel plugin (`commercial-legal`). The skill's name is `saas-msa-review`.